Enterprise Frontier Safeguards is at the beta stage, and workspaces can use it with customer-owned storage, meaning the organization's own Amazon S3 or Google Cloud Storage bucket. It is made available under the agreement the organization has with Anthropic. Examples of such an agreement are the Internal use only terms, the Commercial Terms of Service (https://www.anthropic.com/legal/commercial-terms), and the Service Specific Terms (https://www.anthropic.com/legal/service-specific-terms).